# The tool loop in the Ruby MCP tutorial client

An MCP client sits between a language model and a Model Context Protocol (MCP) server, which exposes tools. The Ruby client in the MCP "Build an MCP client" tutorial shows how one user query can become several exchanges with Claude.

Processing begins with discovery. On each submitted query, the client obtains the list of available tools from the server and sends Claude the query together with the tool descriptions. The choice of tools belongs to Claude, and that choice may be to use none.

When a response requests tools, the client executes every requested call through the MCP server. It then returns two things to Claude: the assistant turn that contained the requests, and all of the tool results. The tools are attached again on this follow-up request. The tutorial's `chat` helper does so on every API call:

```ruby
def chat(messages, tools)
  anthropic_client.messages.create(
    model: ANTHROPIC_MODEL,
    max_tokens: MAX_TOKENS,
    messages: messages,
    tools: tools
  )
end
```

The cycle of choosing, executing and reporting repeats, and two conditions end it. Either Claude answers without a tool call, or the client reaches the limit held in the constant `MAX_TOOL_TURNS`. The natural language response is then displayed to the user.

The second condition is a recommended practice in its own right. A client that loops over tool calls should cap tool-use turns so that a single query cannot loop indefinitely.